Keeping a brand's voice steady through a model change takes retesting, because any new model might write long-form prose differently, and Claude Sonnet 5 is no exception. A tutoring product with a conversational manner could compare fresh outputs with the voice it wants, then add "Use a warm, collaborative tone. Acknowledge the user's framing before answering." if more warmth is needed. The instructions under review are the product's style prompts, measured against the Claude Sonnet 5 baseline.